**`connectorRequests.retrieve` and `connectorRequests.list` in the Anthropic TypeScript SDK**

`client.beta.organization.connectorRequests.retrieve(directoryConnectorID, { ...params })` sends GET /v1/organizations/connector_requests/{directory_connector_id} and returns one `BetaConnectorRequest`. `client.beta.organization.connectorRequests.list({ ...params })` sends GET /v1/organizations/connector_requests and returns a `BetaConnectorRequestsPageCursor`. Both are beta methods for reading an organization's connector requests. A connector request is identified by the directory connector ID, which is what `retrieve` expects first.

```ts
await client.beta.organization.connectorRequests.retrieve(directoryConnectorID, { ...params });
await client.beta.organization.connectorRequests.list({ ...params });
```